A finance manager likes the sample analyst's answers but wants a second pair of eyes on its figures. The assistant-ui × Claude Managed Agents quickstart suggests an extension called the multiagent red-team pass. It adds a roster to the analyst so that it hands its numbers to a toolless reviewer, an agent with no tools:

```
multiagent: { type: "coordinator", agents: [...] }
```

Her developer edits `agents/spreadsheet-analyst.md` and runs `ant apply --yes`, but that isn't the whole job. The handoff events, `session.thread_created` and `agent.thread_message_sent/received`, already arrive on the session's stream. The reducer, `lib/managed-agents/reducer.ts`, which turns events into displayed messages, currently ignores them. The extension therefore also needs a rendering branch so the handoff appears in the chat.